Reading the request logs of a smart-home setup agent, a developer sees the whole conversation going out again on every turn, even after she enabled Claude's discount for repeated input. She suspects a misconfiguration.

This is how prompt caching on Claude Platform works. It does not stop an agent loop from resending the conversation. It changes the billing and the speed:

- The cached prefix, the repeated opening part of the prompt, is billed at the cache-read rate. That rate is a tenth of the input price or less and differs by model.
- The resent content processes faster.
- Each turn pays the 1.25x cache-write rate only for new content.

The cache's default lifetime is 5 minutes. Her agent's turns are seconds apart, so the discount applies to most tokens on every turn.